**One AWS account per team, plus a fallback for everyone**

Suppose a payments team and a search team each need their own AWS account on Amazon Bedrock, while all developers share a common fallback. The Claude apps gateway expresses this as one named upstream per team, each pairing a role with an identity provider group, followed by an unrestricted upstream placed last because it is open to all. The keys involved are `assume_role` and `groups`; the latter needs Claude Code v2.1.314 or later on each gateway replica.

```yaml
upstreams:
  - name: bedrock-payments
    provider: bedrock
    region: us-east-1
    auth: {}
    assume_role:
      role_arn: arn:aws:iam::111111111111:role/claude-gateway-bedrock
    groups: [payments-eng]
  - name: bedrock-search
    provider: bedrock
    region: us-east-1
    auth: {}
    assume_role:
      role_arn: arn:aws:iam::222222222222:role/claude-gateway-bedrock
    groups: [search-eng]
  - name: bedrock-shared               # no groups: open to everyone, so listed last
    provider: bedrock
    region: us-east-1
    auth: {}
```